**Q: I make music in Ableton and saw something called Ableton Knowledge for Claude. What is it, and is it an official Ableton thing?**

Ableton Knowledge is a plugin in the Claude marketplace that lets you ask Claude questions about Ableton products. It covers Ableton Live, Push, Move, Note, Cloud, Link and Max for Live. Ableton is named as its maker, but the listing labels the plugin experimental and says, "This is a prototype and not an official Ableton product." So the company built it, yet by the listing's own description it is a prototype and does not have the standing of an official release.